**We're comfortably under the Admin API rate limit, yet our parallel export of Claude Academy enrollments gets 429s. How come?**

`GET /v1/organizations/academy/enrollments` has a limit of its own in addition to the Admin API's rate limit. Staying below the general limit doesn't guarantee that you're below this one. A 429 here means that your organization sent too many requests.

When you get one, read the `retry-after` header, which gives a number of seconds. Pause for that long, then repeat the request. Also change the export so that it sends one request at a time and waits for each response before starting the next. Raising `limit` from its default of 20 toward the maximum of 1,000 reduces how many requests the export needs.